Portal first, people second: an admin opens the Verification Portal and agrees to the terms, and after that the company requests the remaining instructions from its Anthropic account team. Those instructions stay on hold until the team says the organization is cleared to offer the safeguards to customers. This sequence is how an approved company begins Enterprise Frontier Safeguards (EFS) setup when it runs on Claude Models on Google Cloud (Anthropic managed) or Claude Platform on AWS.